If a Claude Desktop SSH remote session loses its running turn when the SSH connection closes, the host may be ending the user's processes at logout. On such hosts, neither the remote server nor the Claude Code engine outlives the connection that launched them. Linux hosts behave this way when systemd-logind has `KillUserProcesses` set to `yes` for the SSH user. The fix belongs to the host's administrator, who can exempt that user, with `KillExcludeUsers` as one way to do it.